**A 90K-token reply is too long for two thinking models**

Suppose a task needs about 90K tokens of thinking and text in one Claude API response. Models with a 128K maximum, such as Claude Opus 4.6 or Claude Haiku 5.5, have room for it. The two exceptions among models that support thinking are Claude Haiku 4.5 and Claude Opus 4.5, which stop at 64K. Moving the work to batches doesn't help there, because the extended output beta excludes both models.